**anthropic-version on List Code Artifacts**

`anthropic-version` is a string request header of the List Code Artifacts endpoint (`GET /v1/compliance/apps/code/artifacts`) in Anthropic's Compliance API, the endpoint that lists Artifacts owned by organizations under a parent organization. Anthropic's example request gives the header the value `2026-10-21` and sends it together with an `Authorization` bearer header:

```bash
curl https://api.anthropic.com/v1/compliance/apps/code/artifacts \
    -H 'anthropic-version: 2026-10-21' \
    -H "Authorization: Bearer $ANTHROPIC_COMPLIANCE_API_KEY"
```